SDK-validated constraints are the `#[Constrained]` attribute arguments that the Anthropic PHP SDK handles itself instead of having the API enforce them. The group consists of `minimum`, `maximum`, `multipleOf`, `minLength` and `maxLength`. For each, the SDK removes the constraint from the structured output schema that it sends, appends it to the field's description, and validates the response against it. Here `minimum` and `maximum` get that treatment:

```php
#[Constrained(description: 'Age in years', minimum: 0, maximum: 150)]
public int $age;
```